# Questions and answers: finding the right compliance activity

An administrator with a question about a past event can look it up in the Compliance API feed, `GET /v1/compliance/activities`, once the activity type is known.

**A member says a file would not open in Claude.ai. Which type shows a denial?**
Filter `activity_types[]` by `claude_file_access_failed`. That activity records a user being denied access to a file in Claude.ai.

**Did someone stop the credit that came with the move from Team to Enterprise?**
Look for `claude_enterprise_upgrade_credit_updated`. The credit is the monthly usage credit an organization receives for upgrading from the Team plan to the Enterprise plan. An `action` of `cancelled` means an organization admin cancelled it, and `resumed` means an admin turned it back on. Either step applies to the credit together with its accompanying recurring monthly charge. The field can also be `unspecified`.

**Was auto mode or the workspace egress allowlist edited for Claude Desktop?**
Open a `claude_desktop_deployment_configuration_updated` activity and read `local_execution_settings_changed`. Among its entries are settings that decide what may run on members' machines without asking or where it may connect. Auto mode and the egress allowlist belong to that group, as do the disabled built-in tools, extension loading and signing, the local-server and always-allow switches, and a managed server's tool permissions and sign-in mode.

**Does that array also reveal a changed helper program?**
It names the setting by path and never gives the value. Settings that name something on members' machines are covered: a credential helper program, a headers helper, the command, arguments or environment helper of a local MCP server, and a cloud SDK directory, file, CLI or named profile.